An IT administrator at a logistics company is editing Claude Code settings that name plugin catalogs. Developers there have always added catalogs from the command line, and she wonders how her settings should describe where a catalog lives.

The object she needs is a marketplace source. It tells Claude Code where to fetch a plugin marketplace's `marketplace.json` file, and it comes into being in one of two ways. A person can write it in settings, where its `source` values are used in `extraKnownMarketplaces`, `strictKnownMarketplaces`, and `blockedMarketplaces`. Claude Code can also build one when someone runs `claude plugin marketplace add`, which is why the developers never wrote one by hand.

She should check that each `source` value is valid for the setting she puts it in. Some values, such as `{"source": "skills-dir"}`, are valid only in the policy lists `strictKnownMarketplaces` and `blockedMarketplaces`.